**Which Claude interface did PwC use for its internal training: chat or something else?**

PwC ran the training in the Claude Code CLI, the command-line interface, inside VS Code. That was a change of plan. Partner Ussama Baggili told Anthropic that when PwC first planned the internal training, the thought was that the Claude chat version would be best. The organizers changed course because they believed in choice and did not want to assume they knew best how the Claude products would be used. Training in the CLI was meant to start building muscle memory for more technical usage. From that point, trainees could decide for themselves which product they preferred for regular use.